### Five tools, one of them recursive: all or nothing?

*I was told programmatic tool calling is a request-wide switch, so my one tool with a self-referencing schema forces me to disable it for the other four. True?*

That's mistaken. On the Claude API, each tool opts in through its own `allowed_callers` field. A recursive `$ref` in `input_schema` blocks only calls made from Claude's code; direct tool calling still accepts that schema unchanged. Leave `allowed_callers` off the recursive tool, or state it explicitly:

```json
"allowed_callers": ["direct"]
```

Your other four tools can stay callable from code in the very same request:

```json
"allowed_callers": ["code_execution_20260120"]
```

They still depend on the code execution tool, version `code_execution_20260120` or later, being in the `tools` array.